**We want each session limited to three open workflow runs on self-hosted Claude Managed Agents. Possible? And could we go well above the default later if demand grows?**

Three works, but going above the default doesn't. The setting is `workflows.max_open_runs` (`CMA_WORKFLOWS__MAX_OPEN_RUNS`), which counts the dynamic workflow runs that one session has open. It accepts values from `1` to `10`, and `10` is also the default, so the only change available from a fresh install is downward.

With the value at `3`, the server refuses to start another run for a session that already has three open. If demand grows, you can return to `10`, which is as high as the setting goes.